**Q: Any way to test my Python browser toolset driver locally, without making API calls?**

Yes. Build a `BetaToolUseBlock` by hand and pass it to your driver's `tool_result()` method. Here `browser` is your `browser_toolset_20260801` driver instance in the Anthropic Python SDK:

```py
from anthropic.types.beta import BetaToolUseBlock

browser.tool_result(BetaToolUseBlock(
    type="tool_use",
    id="toolu_1",
    toolset_name="browser",
    name="navigate",
    input={"url": "example.com"},
))
```

Set `name` to the member tool you want to exercise and keep `toolset_name` as `"browser"`. The call also runs the policies and your `confirm` callback, so this example tests your `url_policy` and approval logic along with `navigate`. A refusal or failure comes back as an `is_error` result that you can inspect.